**Deleting our storage destination isn't an option for us. Can I just drop the IAM roles instead?** *Seems like it gets the same result.*

Not as a first move. When an organization can't delete the storage destination for its Enterprise Frontier Safeguards (EFS, in beta) Amazon S3 bucket, it should talk to its Anthropic account team before removing Anthropic's access, and removing the bucket's IAM roles is exactly how that access is removed. Two situations lead here. On Claude Platform on AWS, a destination can't be deleted after a workspace has used it. On Claude Platform, the delete is available only if Anthropic's records show that the organization uses Claude for internal tools alone. Keep the roles until you've had that conversation.